Kwame, a site reliability engineer, notices that an organization webhook shows "disabled" in its `state`. He needs to find out whether Anthropic switched it off or a teammate did.

The read-only `disabled_reason` attribute on `anthropic_beta_organization_webhook`, in the Anthropic Terraform provider, answers this. When Anthropic has disabled the endpoint automatically, it holds the reason. It is an empty string in two cases: while the endpoint is enabled, and when the user disabled it. For Kwame, a "disabled" `state` with text in `disabled_reason` means Anthropic turned the endpoint off and tells him why, while a "disabled" `state` with an empty reason points to his own side. Turning the endpoint back on is done with the API, since Terraform doesn't change `state`.